**The prefix in Claude API prompt caching**

In Claude API prompt caching, the prefix is the cached text: everything from the start of the request up to and including the block that carries the cache marker. You don't tell the API which item to store. You mark where caching stops, and everything before that point is included. When a later request begins with exactly the same prefix, the API reads it from the cache rather than processing it as new text.